**If I run the clinic memo skill and hand the result to my professor as is, have I written a case memo?**

Not according to the skill itself. The template for `/legal-clinic:memo`, in Anthropic's claude-for-legal repository, includes a note headed "What this memo is NOT." It says the document is a scaffold, not an analysis. The `[STUDENT ANALYSIS]` blocks, where the student applies the rule to the facts, are described as the place the educational value lives, and filling them in is the work. The note ends: "A memo where those blocks are still empty is a memo that hasn't been written yet."